The spiffe-helper sidecar supplies the JWT-SVID identity token to a Kubernetes pod that calls the Claude API with Idira Secure Workload Access (SWA). It runs `spiffe-helper -config helper.conf` as the same user as the workload, with `helper.conf` mounted in its working directory, for example from a ConfigMap. To keep the token off disk, mount a memory-backed `emptyDir` volume (`medium: Memory`) at `/run/swa-agent/anthropic` in both the sidecar and the application container.